**Q: We're changing the architecture as we switch languages. I expect the Claude Code Migration Kit's behavior matching still applies as is, but what else shifts?**

Your expectation is right: behavior matching works unchanged in a redesign, because it never sees your internals. The kit defaults to structure-preserving migrations, which keep the same architecture and data structures in a new language, so a redesign alters other parts. The rulebook becomes a design document that says what the new architecture is, instead of a lookup table of how each construct translates. The unit of work becomes a module or subsystem instead of a file. One part also breaks, since the Step 2 bakeoff is invalid for redesigns.